`Code review skipped: PR Steward's own push` is a title the `Claude Code Review` check run can carry in Code Review, Claude's managed GitHub review service. PR Steward can push its own fix for an Important finding. Under this title, the severity counts are copied from the last review, so they may include findings PR Steward has fixed since then, and they omit any problems in the commits Code Review skipped. Comment `@claude review` to update the counts. To require a review of those commits before the merge, make your CI job fail on this title.